**Q: I treat `held` from `reloadPlugins()` as a simple boolean, so `undefined` is the same as `false`. Anything wrong with that?**

They mean different things. In the TypeScript Agent SDK, `held` reports the result of passing `{ holdOnCacheImpact: true }` (Agent SDK v0.3.268 or later), which holds a reload that would invalidate the prompt cache.

* `true`: the reload wasn't applied, and the collection fields (`commands`, `agents`, `plugins`, `mcpServers`) describe the session as it still is. Call `reloadPlugins()` again without the option to apply it anyway.
* `false`: the check found no cache impact, and the reload was applied.
* Absent: you didn't pass the option, or the Claude Code executable is older than v2.1.268 and applied the reload.

Only `false` confirms that the check found no cache impact.